Follow-up questions work when the agent remembers earlier turns, and a one-to-one mapping from chat thread to managed session provides that memory. The mapping lasts only as long as the server process, because it is stored in memory: a restart or a serverless cold start means new sessions, a limit the README accepts for a demo but not for production. Raw agent activity is visible through a Console trace URL logged per session. This design is used by the Claude Managed Agents × CopilotKit finance assistant quickstart.